Priya runs the internal wiki for a regional logistics company. Several pages end with the line "now open Claude and start a new conversation," and colleagues keep telling her they lose their place while hunting for the app. She wants a clickable link that takes them there directly.

Deep links in Claude Desktop cover this. Claude for macOS, Windows, and Linux responds to the `claude://` URL scheme in much the same way that a browser responds to `https://`. A deep link is a URL that opens the app at a particular destination: a chat, a Claude Cowork session, or a Claude Code session. Websites, scripts, and other apps can all use these links.

For her wiki, Priya points a link at this address, which opens a new chat:

```
claude://claude.ai/new
```

For the other two destinations she would use `claude://cowork/new` or `claude://code/new`.